**Q: How is next-steps built? Where's the code, and which events does it listen to?**

According to its README in anthropics/claude-plugins-community, next-steps is a function-hooks plugin, and its hooks live in `hooks/register.tsx`. It attaches to three hooks:

- `turn.complete` forks the session with `$.model.fork` to ask for likely next prompts.
- `ui.render`, on `AbovePrompt`, draws the suggestions as buttons.
- `turn.start` hides the suggestions.

Together they produce what the user sees: up to three suggested prompts appear above the input box after a turn finishes, and they disappear when the next turn begins.